Keeping only the highly variable genes (HVGs) of an AnnData object, and doing so first, is the remedy that Anthropic's Bio-Research plugin gives for a dataset with too many genes. Its scvi-tools data preparation reference, which says scvi-tools works best with 1,500-5,000 HVGs, identifies an excess of genes as the cause of a memory error.

```python
adata = adata[:, adata.var['highly_variable']].copy()
print(f"After HVG selection: {adata.shape}")
```